**How to deploy Canopy and start the agent's build**

Canopy is the demo app in anthropics/riv2025-long-horizon-coding-agent-demo, an archived Anthropic repository in which an autonomous agent builds full-stack applications from GitHub issues. Its README says the code is a starting point rather than a production-ready template, and advises reviewing the IAM policies, command allowlist and test-verification gates before deploying to an account with real workloads or data. These steps come from the repository's CLAUDE.md.

1. Deploy the infrastructure and look up the ECR URI, the address of the image registry:

```bash
make deploy-infra
make show-config
```

2. Log Docker in to ECR in us-east-1, then build for ARM64 and push:

```bash
aws ecr get-login-password --region us-east-1 | docker login --username AWS --password-stdin <ECR_URI>
docker build --platform linux/arm64 -t <ECR_URI>:latest .
docker push <ECR_URI>:latest
```

3. Run `make update-runtime-env`, repeat `make get-runtime` until it shows `"status": "READY"`, and finish with `make reset`.

4. Create the issue:

```bash
gh issue create --repo KBB99/riv2025-long-horizon-coding-agent-demo --title "[MVP] Canopy Build" --body "Build the Canopy app as specified in BUILD_PLAN.md."
```

5. Add a rocket reaction to that issue, then start the workflow with its number:

```bash
gh workflow run "Agent Builder" --repo KBB99/riv2025-long-horizon-coding-agent-demo -f issue_number=<ISSUE_NUM>
```

CLAUDE.md described what followed in a status note dated 2026-02-26, which called the end-to-end pipeline fully operational. An issue carrying a rocket reaction set off the agent through the issue-poller and agent-builder workflows. The AWS Bedrock AgentCore container started, cloned the repository and ran the Claude SDK against Bedrock. Generated code was committed to the `agent-runtime` branch, and a post-commit hook pushed it.